Where the tunnel stack will run determines the tooling for a Claude Enterprise MCP tunnel. A Kubernetes target points to Helm. A Linux host or VM points to Docker Compose, at version 2.24 or later. On that path the engineer works in a bash or zsh shell as a user who has both Docker access and `sudo`, and also needs OpenSSL 3 and cosign at version 3 or later.